**System prompts, tool definitions, and hidden reasoning stay out of Inference hooks**

System prompts, tool definitions, and Claude's hidden reasoning are never included in the transcript that Inference hooks send to a Claude Enterprise organization's AI security server, so the server has no way to inspect them. The prompt frame instead delivers the conversation up to the current model call. That covers message text, tool calls together with their results, text extracted from attachments, and prior turns.